Yusuf is automating a project board where a menu appears only when the pointer rests on a card, and cards move between columns by dragging. Two browser tools in Anthropic's beta Messages API cover these motions, with different targeting rules. `hover` moves the cursor to a coordinate or element without clicking, and its `target` is a `BetaBrowserClickTarget`, so either a point or an element reference is accepted. `left_click_drag` presses at `from`, drags to `target` and releases. Both of those must be coordinate targets, measured in viewport pixels, so an element reference such as `ref_7` cannot be used for either end. Dragging a card to the right looks like this:

```json
{
  "from": { "type": "coordinate", "x": 150, "y": 300 },
  "target": { "type": "coordinate", "x": 520, "y": 300 }
}
```